**Q: What's the smallest valid entry for a brand-new model ID in self-hosted Claude Managed Agents, and which output cap comes with it?**

For an ID such as `acme-sonnet`, the `models.settings` entry must include `fast_supported`, which states whether the model accepts `speed: "fast"`:

```yaml
models:
  settings:
    acme-sonnet:
      fast_supported: false
```

Leave out `max_tokens` and it defaults to `64000` for that added model. The server uses this value on each model call, and it can't exceed the model's output limit, so set it explicitly if your model's limit is lower. One exception covers both rules: when the new ID is a known model's ID followed by a hyphen and more text, `fast_supported` isn't required and the `64000` default doesn't apply.